Zoom Whiteboard for Claude, the Claude marketplace plugin for creating and managing Zoom whiteboards from Claude, lists 16 tools. They fall into four groups: five tools create whiteboards, four list, retrieve, update or delete existing whiteboards, four manage a whiteboard's collaborators, and three work with whiteboard content. The full set is:

```
add_collaborators_for_a_whiteboard
create_a_whiteboard
create_a_whiteboard_by_script
create_a_whiteboard_for_brainstorming
create_a_whiteboard_for_meeting_summary
create_a_whiteboard_for_strategy_analysis
delete_a_whiteboard
delete_a_whiteboard_collaborator
get_a_whiteboard
get_collaborators_of_a_whiteboard
list_whiteboards
update_a_whiteboard_collaborator
update_a_whiteboard_metadata
whiteboard_content_delete
whiteboard_content_get
whiteboard_content_save
```